**Planning 60–80 minutes of K–2 literacy**

A K–2 teacher who requests a complete block, and only such a teacher, gets a plan of 60–80 minutes with seven typical stages. It opens with oral phonological awareness, then explicit phoneme-grapheme mapping with real and nonsense words, then decodable practice in connected text. A read-aloud of complex text follows, nonfiction at least half the time. Discussion of 2 Tier 2 vocabulary words leads to shared writing of 1–2 co-constructed sentences. The exit ticket pairs a word-reading item with a word-spelling item. This is the full literacy block of `k12-lesson-plan-creation`, included with Claude for Teachers.